**Briefing: what data Grasp offers in Claude, and how to get it out**

*What is Grasp?* It is a connector in the Claude marketplace for people who research private markets. Users find opportunities with it, screen them and analyse them while working in Claude.

*How large is the dataset?* Grasp's marketplace listing counts 500k+ deals, 500k+ buyers and 100m+ companies. The buyer and deal figures are the same size, while the company figure is far larger.

*What does Grasp say about its coverage and origin?* The listing describes what the connector brings into Claude as "the most exhaustive private-market database", "with data straight from the source". Both phrases are the listing's wording about its own product.

*How does a user see which tables exist and what they hold?* The connector has six tools for reading, querying and exporting tables. Among them, `grasp_list_tables` lists tables, `grasp_describe_table` describes one, `grasp_get_table` fetches a table and `grasp_get_table_rows` fetches its rows.

*Can the data be queried or taken elsewhere?* Yes. The other two tools in that group are `grasp_query_table` and `grasp_export_table`. They correspond to the listing's statement that users can "query and export exhaustive data tables".

*Where does this fit in a deal process?* Querying and exporting are one part of the deal research that the listing says Grasp runs end to end, alongside list building, structured research, analysis of financials and ownership, company profiles and decision-maker contacts.